**Q: I found a file called skill-template.md in Anthropic's data plugin. What is it for?**

It is the template to use when generating a new data analysis skill for a specific company. The file is a reference file of the data-context-extractor skill, which belongs to the data plugin in Anthropic's GitHub repository anthropics/knowledge-work-plugins. Its path is `data/skills/data-context-extractor/references/skill-template.md`.

The template is a Markdown outline full of bracketed placeholders such as `[COMPANY]`, `[WAREHOUSE_TYPE]` and `[TABLE_NAME]`. Each one stands in for a detail of the company's own data setup. The opening instruction reads: "Use this template when generating a new data analysis skill. Replace all `[PLACEHOLDER]` values."